A domain entry for the Claude Managed Agents web tools (`web_search` and `web_fetch`) names a host without a scheme or a port. That makes `https://example.com` and `example.com:443` invalid in `allowed_domains` and `blocked_domains`, and an IP address is invalid in any form. Two variations are tolerated: matching is case-insensitive, and a single trailing `/` is ignored. Non-ASCII characters are rejected, so such a domain is written in Punycode, the ASCII form with the `xn--` prefix. Violations return a 400 `invalid_request_error`.